`anthropic-user-profile-id` is the request header in which a Claude Platform application sends its approved user profile's ID when one profile covers the whole application for Enterprise Frontier Safeguards (EFS). Include it on every request, and send those requests through the workspace that has EFS turned on. With a placeholder standing in for the real ID, the header looks like this:

```
anthropic-user-profile-id: <your user profile ID>
```